An IT administrator, Leila, is asked whether staff may use AI tools that display interactive widgets from outside servers. She wants to know whether anyone is defining what such a widget is allowed to do, and how far along that effort is.

When the widgets come over the Model Context Protocol (MCP), the relevant extension is MCP Apps, and its security model belongs to the MCP Apps Working Group. That model spans the threat model, sandboxing, security policy, permissions, and auditability of UI-initiated actions. The group's charter, whose initial version is dated 2026-05-21, lists formalizing the security model and extending sandboxing and permissions as a workstream championed by Ido Salomon (@idosal). Its status is In Progress and no target date is given. Leila can record that status in her assessment and check the modelcontextprotocol/ext-apps issues and pull requests on GitHub for live work.